City residents text a non-emergency line about potholes, streetlights and missed trash pickups, and each message must reach the right crew within moments. The budget note asks for "fast and cheap".

Both words resolve to Claude Haiku 5.5, `claude-haiku-5-5`, the current Haiku for high-volume, latency-sensitive work such as routing and classification. So do "haiku", "haiku 5.5", "latest haiku" and "newest haiku". It costs $0.10 / $0.50 per million tokens (MTok) when the prompt is 100K tokens or fewer, and $0.50 / $2.50 above that.

Only a request naming "haiku 4.5" maps to the earlier `claude-haiku-4-5`, which is still served. Code written for Claude Haiku 4.5 may need changes: on Claude Haiku 5.5, `budget_tokens`, assistant prefill and non-default sampling parameters return a 400 error, and on API version `2026-10-21` any sampling value is rejected.